**Q: Our linter-minded lead bans string matching on error messages. Can I handle Compliance API local session 404s without it?**

Not fully. Matching on the HTTP status and `error.type` is the right default, but two responses for local sessions (those on users' machines) share both: `Local session not found.` and `Local sessions are not available.` are each a 404 with `not_found_error`. The message text is what separates them. In Python, with the parsed JSON body:

```python
def classify_local_404(body):
    message = body["error"]["message"]
    if message == "Local sessions are not available.":
        return "endpoints_unavailable"
    if message == "Local session not found.":
        return "session_unreadable"
    return "unrecognized"
```

The first concerns the endpoints as a whole and can be temporary, while the second concerns one ID. Messages might be reworded over time, so keep a fallback branch.